An HR coordinator named Priya has heard her company's product team talk about giving their AI agents a shared place to store data and run day-to-day work. She assumes the tool is meant for product people and wonders whether her own department would be out of scope.

The marketplace listing for the Airtable plugin for Claude says otherwise. It describes Airtable as "the database and operations layer for your agents," and it applies that description across several kinds of work: product, marketing, sales, ops, HR, or a custom business app. HR is named explicitly, alongside the product work her colleagues do. This is the listing's own characterization of Airtable, and Priya can read it on claude.com at https://claude.com/marketplace/plugins/airtable before raising the idea with her manager.